A developer who has just joined a bicycle-rental app team is asked to prove to Anthropic that the company runs a certain cloud account, so that an approved program can apply to its Claude calls. A teammate mentions in passing that the account has "some special data retention arrangement".

That remark is a reason to pause. The task is to create a linked cloud account through the Verification Portal, and three data retention situations require contacting the Anthropic account team before doing so:

- The account already has zero data retention (ZDR).
- The account has a data retention exemption.
- The organization offers ZDR to its end customers.

The developer should find out whether any of the three describes the company and, if one does, speak to the account team first. The setup itself begins with a step to check for reasons to wait, and only Anthropic can unlink an account afterward.